**Claude Desktop gives me four Remote Control options. What's the difference?**

Each choice in Claude Desktop's **Use Remote Control from your phone and other devices** dropdown answers two questions. The first is whether new Code tab sessions connect, which makes them appear on your other devices. The second is whether Desktop offers your folders to those devices so they can start new sessions.

| Choice | New Desktop sessions connect | Folders offered to other devices |
| :- | :- | :- |
| **Off** | No | No |
| **Only continue existing sessions** | Yes | No |
| **Only start new sessions** | No | Yes |
| **Continue and start new sessions** | Yes | Yes |

To pick up desk work on your phone without offering folders, choose **Only continue existing sessions**. The dropdown is in **Settings > Code** or **Settings > Claude Code**.